# Questions and answers: model, effort, and session feedback in Claude Code

**How do I make Claude Code open on Sonnet 5 every time?**
Add `"model": "claude-sonnet-5"` to your personal `~/.claude/settings.json`. Every session then starts on that model.

**What effort level does Sonnet 5 use, and can I raise it?**
Sonnet 5 defaults to `high`. A `modelSettings` entry runs it above that default:

```json
{
  "modelSettings": {
    "claude-sonnet-5": { "effortLevel": "xhigh" }
  }
}
```

**Should I use `/effort` or `--effort`?**
That depends on how long the choice should last. For a level that is saved for a given model, use the `/effort` command. For a level that applies to one session only, use the `--effort` flag.

**How can I see which model is running and how much context is used?**
Configure `statusLine`, which displays a line below the prompt. This version shows the model name and the percentage of context consumed:

```json
{
  "statusLine": {
    "type": "command",
    "command": "jq -r '\"[\\(.model.display_name)] \\(.context_window.used_percentage // 0)% context\"'",
    "padding": 2
  }
}
```

The command reads two fields, `model.display_name` and `context_window.used_percentage`.

**I switch windows during long tasks. Can Claude Code alert me?**
Yes. Set `"preferredNotifChannel": "terminal_bell"` and notifications ring the terminal bell. A finished task and a permission prompt that is waiting for an answer are two examples of such notifications.